**Polling deployment status after the `deploy` skill first runs**

Suppose a Claude Code plugin has a `deploy` skill and a script that polls deployment status, and the script should begin running in the background only after that skill is first used. No separate monitors file is needed. One entry with `"when": "on-skill-invoke:deploy"`, written as an inline array under `experimental.monitors` in `plugin.json`, does the job:

```json
{"experimental": {"monitors": [{"name": "deploy-status", "command": "\"${CLAUDE_PLUGIN_ROOT}\"/scripts/poll-deploy.sh", "description": "Deployment status changes", "when": "on-skill-invoke:deploy"}]}}
```